**What to compare before committing to a Claude model**

Can the model do the job, how fast does it respond, and what will it cost? A developer picking among Claude models needs all three answers, because the least expensive model can fall short on quality and the most capable one can cost too much at scale. These questions correspond to capability, speed and cost, the three criteria applied across the Claude model family in the Claude Platform guide titled "Choosing the right model".